**Output that reads poorly in the terminal**

Some results from a Claude Code session, such as a chart or a set of options to compare, are hard to take in one line at a time and easier to view and interact with. For those, Claude can build a web page from whatever the session has access to, drawing on the codebase as well as data fetched through connected tools. That page, published to a private URL on claude.ai, is an artifact. Choose it whenever plain terminal text is a poor medium for the result.